The 30-second window on a refresh token in Claude Platform Linked billing (beta) allows one repeat of a used token, for a single purpose: recovering an answer that you lost. A resend more than 30 seconds after first use ends the customer's connection, and you have to link them again. To avoid that, turn off automatic retries for the refresh request in your HTTP client and in any proxy.